**Before I pitch message threads to my team, what do they *not* change?**

Three things stay as they are when you use message threads, the Claude Messages API beta that keeps a conversation server-side so that later requests send only new messages. Pricing is unchanged. Rate limits are unchanged. And prompt caching is still yours to set up: a thread caches nothing for you, and you pick the cache breakpoints just as you would in a request without a thread. Some caching limits do differ inside a thread, so check them before assuming that an existing breakpoint layout carries over. What you can pitch is smaller requests and a lower, steadier time to first token on long multi-turn conversations.